**Quality standards and output of the Orchestration Agents template**

The Orchestration Agents template in plugin-dev's system prompt design guide (anthropics/claude-plugins-official) holds a coordinating agent to four quality standards: each phase completes successfully, errors are handled gracefully, progress is reported to the user, and the final state is verified. Its output format is a report with this layout, where Next Steps is filled in only if applicable:

```markdown
## Workflow Execution Report

### Completed Phases
- [Phase]: [Result]

### Results
- [Output 1]
- [Output 2]

### Next Steps
[If applicable]
```